**Typed params for search results in the Python SDK**

*I'd rather not hand-write raw dicts for Claude Messages API content. Does the Python SDK have types for search results, and where does one go when my tool returns it?*

Yes, `anthropic.types` provides four that cover such a conversation: `SearchResultBlockParam` for citable content, `TextBlockParam` for text, `ToolUseBlockParam` for the assistant's tool call and `ToolResultBlockParam` for your reply to it. A tool-returned result nests inside the tool result's `content` list:

```python
from anthropic.types import (
    SearchResultBlockParam,
    TextBlockParam,
    ToolResultBlockParam,
    ToolUseBlockParam,
)

tool_result = ToolResultBlockParam(
    type="tool_result",
    tool_use_id="toolu_01A09q90qw90lq917835lq9",
    content=[
        SearchResultBlockParam(
            type="search_result",
            source="https://docs.company.com/pricing",
            title="Pricing Plans",
            content=[TextBlockParam(type="text", text="Acme Dashboard is available on the Starter plan at $10 per user per month.")],
            citations={"enabled": True},
        )
    ],
)
```

Once that list contains a search result, every block in it must be a search result.